# Deny rules in Claude Code

Claude Code decides whether a tool call may run by checking permission rules, which are strings of the form `Tool` or `Tool(specifier)`. The `permissions.deny` key holds the rules for tool uses that Claude Code blocks. Its value is an array of these strings, and it is unset by default. Any of the four settings files can carry it: user (`~/.claude/settings.json`), project (`.claude/settings.json`), local (`.claude/settings.local.json`), or the managed settings that an organization deploys. For a single session, the `--disallowedTools` flag adds deny rules alongside the ones in the key.

Files that hold API keys, secrets or environment values are what the key is meant to guard. When a file matches a deny rule, Claude Code leaves it out of file discovery and search results, refuses reads of it, and blocks the Edit and Write tools on that path. The protection has a boundary: other commands, such as a script that opens files itself, can still get to the file unless the sandbox blocks them.

The tool name in a deny rule can be a glob pattern. This setting denies every MCP tool:

```json
{
  "permissions": {
    "deny": ["mcp__*"]
  }
}
```

A rule of `"*"` denies every tool. One tool gets special handling: Claude Code ignores a deny rule for `EndConversation` as long as Claude still has any other tool available.

Older setups may contain an `ignorePatterns` configuration. That configuration is deprecated, and `permissions.deny` is its replacement.